**Pretty sure the Claude Tag API is generally available on every plan now. Do I still need a beta header?**

You do, and it isn't on every plan. The Claude Tag API has beta status, and only Claude Enterprise organizations can use it. Its beta header is:

```
experimental-claude-tag-2026-10-21
```

If your aim is to keep hand edits from undoing what you configure through the API, the relevant feature is read-only mode. While that mode is on, claude.ai and Slack refuse certain manual changes. Other manual changes are still allowed, so the protection is partial.